A wedding venue group's developer wrote a nightly job that lists Claude's allow rules through the API and raises an alert if a banned host appears. The job reports nothing, yet one channel still gets through.

The job covers only part of the audit. With Claude Tag (API in beta, Claude Enterprise organizations only), confirming that a host such as `api.example.com` stays blocked means checking four places:

- Every Bundle's allow entries, counting wildcards like `*` and `*.example.com`, which an exact-name search misses.
- Every Bundle's credentials, since a matching credential also lets a request through.
- Each channel's own Bundle.
- Each channel's environment, which controls some requests that domain entries don't cover, such as fetch tool pages.

The third item can't go into the job. The Claude Tag API can't read a channel's own Bundle, so someone has to inspect it in claude.ai.